The Spend by tag page in Claude Enterprise breaks down an organization's spend by tag, a reporting category such as `cost_code`. It sits at Organization settings > Spend > Usage > Spend by tag. Choosing a tag in the "Group by" menu lists each of that tag's values, with the amount split between projects on one side and chats and sessions on the other. The "Period" and "Product" menus narrow what is shown, and "Export CSV" downloads the results. The data runs through the end of yesterday in UTC.